**Tenant approval comes before the Microsoft 365 permission check**

An unapproved connector stops Claude's check of Microsoft permissions from running at all. On Team and Enterprise plans, this happens when the organization's Microsoft Entra tenant has not yet approved the Microsoft 365 connector. One way forward is handing the task to the Microsoft administrator with one link, good for both apps the connector uses (**M365 MCP Client for Claude** and **M365 MCP Server for Claude**), which comes from **Copy link**. The other way is selecting **Approve in Microsoft Entra**.